**Trading the wait for irreversible starts**

Waiting for Claude's response to end before running a turn's calls is the SDK tool runner's default. The beta browser and computer toolsets can skip that wait and begin a call mid-stream, at a cost: once begun, the action goes through even when the response is truncated (at `max_tokens`, say) or your loop exits early, and its result is never read by Claude. This mode is called early start. Enable it with `stream=True` and `run_tools_eagerly=True` in Python, or `stream: true` and `runToolsEagerly: true` in TypeScript. Your loop then receives streams where it previously received messages.